**Decision guide: four early choices for a RAG project with Claude**

Retrieval augmented generation (RAG) lets Claude answer from your own knowledge base by retrieving relevant passages first. The answers below reflect the Claude Cookbook's Python RAG guide, published July 2, 2024.

**Where should the pipeline start?**
The guide starts from basic RAG, also known as "Naive RAG". Documents are cut into chunks at their headings, with each chunk limited to what falls under one subheading. Each document is embedded, meaning converted to a vector. Cosine similarity then selects the documents used to answer a query.

**Should the vectors sit in memory or in a hosted service?**
For working through the example, an in-memory vector database is what the guide provides, in the form of a custom Python class called `VectorDB`. For a production application, you may want to use a hosted solution instead.

**Is one retrieved chunk per question enough?**
It is not enough for questions like some of those in the guide's test set, whose correct answers require synthesis between two or more chunks. The system has to be able to load more than one chunk at a time.

**What should the test data contain?**
The guide's dataset offers a pattern. It consists of 100 synthetically generated samples in `evaluation/docs_evaluation_dataset.json`, each with these parts:

| Part | Purpose |
|---|---|
| Question | The query given to the system |
| Relevant chunks | The documentation chunks that retrieval is expected to return |
| Correct answer | The right response to the question |

Opening that JSON file lets you inspect the samples before writing your own.